Amazon Bedrock (`bedrock-mantle` and `bedrock-runtime`) applies three rules of its own to Resumable Messages, the Claude beta feature that continues a stopped turn with a resumption token:

* The token's scope is the AWS account, which takes the place of the organization and the workspace.
* A request in a batch inference job doesn't get a token and can't send one.
* Message threads are not available, with or without Resumable Messages.

The feature is not available in AWS GovCloud.